**Managing the workspaces of a federation rule**

Attaching a workspace to a federation rule in Anthropic's beta Organization API means a `POST` to `/v1/organizations/federation_rules/{federation_rule_id}/workspaces`. Seeing which workspaces the rule has means a `GET` on that same path. Either way the caller must present an `org:admin` OAuth access token, as an Admin API key is not accepted. The two endpoints are Add Federation Rule Workspace and List Federation Rule Workspaces.